Suppose a security team wants a say over a member's claude.ai attachment before Anthropic stores it and before Claude receives it. The team's AI security server can get the file's details and approve or refuse the upload. The feature behind this is the file check, a part of Inference hooks that is in beta for Claude Enterprise. Two limits apply: some uploads never go through the check, and a member intent on bypassing it is able to, so it doesn't act as a hard boundary.